**Q: A teammate told me the example brand skill in claude-cookbooks has one minimum font size for everything. Is that how it works?**

No, there are four minimums. The sample REFERENCE.md of the applying-brand-guidelines skill, in Anthropic's claude-cookbooks GitHub repository, separates body text from captions and print from digital.

Body text must be at least 11pt in print or 14px in digital formats. Captions may be smaller, down to 9pt in print or 12px in digital formats. These limits are part of the accessibility standards that the file sets for Acme Corporation, its fictional company, alongside the color contrast rules.